Whether a molecule can become a viable drug depends on its chemical and pharmacokinetic properties. Predicting those properties is the stated job of models for absorption, distribution, metabolism, excretion, and toxicity, abbreviated ADMET. The Claude marketplace lists a plugin from a company that describes its models in exactly those terms: Inductive Bio.